**From new session to claimed work item**

Anthropic turns a newly created session into a work item and places it in a queue whenever the session targets a `self_hosted` environment in Claude Managed Agents, a beta feature. Something has to take items off that queue, and it runs on your side. You start a process on your own infrastructure that serves the queue by claiming its work items. That process is called the environment worker.